**Q: A customer in our Claude API chat typed the wrong order number in his first message. Shouldn't we just fix it in the stored history so Claude sees clean data?**

No. Keep that first message as it is, and put the correction in the next message. The customer gives the right order number when he writes again, and your app sends Claude the whole list of messages, with both the original and the correction in it.

Editing something you've already sent means Claude's saved thinking no longer matches the conversation. On some models, including Claude Opus 5.6, the API can then return a 400 error instead of a reply. The same rule covers Claude's own earlier replies, which should also stay unchanged in the list.